**Restricting an AWS KMS key that already protects Claude data**

Before limiting a customer-managed encryption key (CMEK) to chosen Claude Platform workspaces, check whether the AWS KMS key is already protecting data. If so, plan for two changes to the key policy. An additional statement is required for such a key, and it comes on top of the standard change, which swaps in the workspace-limited version of `AllowAnthropicCMEKCrypto`.